Claude Tag, Claude working in a team's Slack, doesn't answer three kinds of group direct message (DM): one that includes someone from another company through Slack Connect, one in a workspace still set to Legacy, and, on Slack Enterprise Grid, one whose members share no workspace. Slack guests are handled separately. Outside Enterprise Grid, a group DM with a guest in it follows the guest setting. That setting defaults to `Restrict`, under which Claude Tag posts its guest notice in place of an answer.